During a busy fundraising week, a fund administrator keeps getting the same questions from the partners: who has signed, who is still a prospect, and who needs an invitation. The carta-closings-companion skill in the Carta Investors plugin for Claude lets her work a fund's closings from chat. Its description lists example requests, with a placeholder in braces for the name: "show closing contacts for {fund}", "who are the prospects on {fund}?", "which LPs have countersigned?" and "what have LPs entered so far". LPs are the fund's limited partners. The skill goes beyond lookups, because she can also ask it to invite an investor to subscribe. That fits the plugin's listing on the Claude marketplace, which describes its skills as write-capable and working via the Carta MCP server.